Developers working under Brendan MacLean at the MacCoss Lab reached a point of barely writing code by hand, mostly giving instructions to Claude Code, according to Anthropic's account of the lab. One of them had doubted agentic coding tools, yet went on to build and ship a new plotting extension for the Skyline protein analysis software and gave Claude Code the credit. That extension, made for visualizing ion mobility data, is the mobilogram pane.